**"I'll add it when a slow call comes up"**

Deferring part of the tool list until it's needed looks economical, but it backfires in a Claude Messages API conversation with async tools. A later change to `tools` throws away the prompt cache. Where preserved thinking is in use, inserting or modifying this particular entry is also among the edits that can fail the prefix check. The entry in question is the wait tool, and declaring it on the opening request, then leaving it unedited, avoids both problems.